Credentials come first and Helm comes last when an MCP tunnel, a research preview feature of Claude Platform, is deployed by hand. The tunnel domain appears in the server certificate, so the operator begins in the Claude Console, creating the tunnel and collecting its token and domain. Next the CA and server certificate are generated and `data/ca.crt` is registered in the Console. The token and certificate then become two Kubernetes Secrets. After that, `values.yaml` is fetched and edited, the `helm template` output is reviewed, and `helm install` finishes the manual (no programmatic access) install.